`/plugin-dev:create-plugin` is a slash command in the plugin-dev toolkit, which is kept in Anthropic's GitHub repository anthropics/claude-plugins-official. The command is a guided end-to-end workflow that takes a user through creating a Claude Code plugin, from the initial concept to a tested implementation. Its instructions have Claude work systematically and in a set order: understand the requirements, design the components, clarify the details, implement following best practices, validate, and test.